**Worked example: three questions, one mock search tool, Claude Haiku 5.5**

The Claude Cookbook "Tool choice" notebook gives `claude-haiku-5-5` a pretend web search tool through the Anthropic Python SDK and sets `tool_choice={"type": "auto"}`, which lets Claude decide whether to call it. The definition has a `name`, a `description` and an object-typed `input_schema` with one required string:

```python
web_search_tool = {
    "name": "web_search",
    "description": "A tool to retrieve up to date information on a given topic by searching the web",
    "input_schema": {
        "type": "object",
        "properties": {
            "topic": {"type": "string", "description": "The topic to search the web for"},
        },
        "required": ["topic"],
    },
}
```

The system prompt supplies the decision rule. Existing knowledge comes first, searching is reserved for queries that Claude cannot answer confidently, and questions about something in the future that hasn't happened yet call for the tool. The current date is included with `date.today().strftime("%B %d %Y")`.

Asked "What color is the sky?", Claude Haiku 5.5 replied in text with an explanation of Rayleigh scattering. "Who won the superbowl in 2022?" was also answered directly: the Los Angeles Rams. The question "Who won the most recent Miami Grand Prix?" went differently, because Claude could not be sure that its knowledge was current. It asked for a search, and the SDK returned this object:

```
ToolUseBlock(id='toolu_01SpdeYBZfEhEMHUgC45MLau', caller=DirectCaller(type='direct'), input={'topic': 'Miami Grand Prix 2026 race winner'}, name='web_search', type='tool_use')
```

The object mirrors the definition. Its `name` matches the tool, and its `input` fills the required `topic` argument with a phrase that Claude wrote. The remaining fields are a `toolu_`-prefixed `id`, the `caller`, and the block `type` of `'tool_use'`.